A bookmark organizer asks Claude to read and tag each link a user saves. Whenever a link fails, the app shows one vague message, and the developer wants to say what actually went wrong.

The web fetch tool in the Claude Messages API retrieves pages by URL and reports failures through an `error_code` inside a `web_fetch_tool_result_error` object. Six of the codes cover bad input and operational problems:

* `invalid_tool_input`: the input is invalid, such as a malformed URL or a scheme other than HTTP(S).
* `url_too_long`: the URL is longer than 250 characters.
* `url_not_accessible`: the fetch failed with an HTTP error.
* `too_many_requests`: a rate limit was exceeded.
* `max_uses_exceeded`: the maximum number of web fetch uses was exceeded.
* `unavailable`: an internal error occurred.

These errors arrive in the body of an HTTP 200 response. The app can map each code to its own message, for example asking for a shorter link on `url_too_long`.